**Comparing the eight figures in the S&P Global earnings preview**

In the 4-5 page HTML report defined by the earnings-preview-single skill (S&P Global plugin, anthropics/financial-services), narrative fills pages 1-2 and figures fill pages 3-5, with a required appendix of data sources at the end. The two halves are to be tightly integrated. Figures are numbered in sequence, and each has a title and a source line.

| Figure | Subject | Form |
|---|---|---|
| 1 | Quarterly revenue and diluted EPS | Bar/line combo, 8 quarters |
| 2 | Gross and operating margin % | Dual line chart, 8 quarters |
| 3 | Revenue growth y/y % | Bars with green/red conditional coloring |
| 4 | Business segment revenue | Table: Segment, Latest Q Rev ($M), % of Total, y/y Change |
| 5 | 1-year stock price | Price line with vertical lines at earnings dates, labeled with quarter and 1-day post-earnings move |
| 6 | Stock versus competitors, indexed to 100 | Thick solid line for the subject company, thinner dashed lines for competitors |
| 7 | LTM P/E versus competitors | Horizontal bars, subject company in navy |
| 8 | Competitor comparison | Table: Ticker, Company, Mkt Cap, LTM P/E, NTM P/E, YTD %, 1-Yr % |

EPS is earnings per share and y/y is year over year. LTM P/E divides the latest price by the sum of the most recent four quarterly EPS figures, while NTM P/E uses the next four quarters' consensus mean estimates.

Figure 3 is shorter than Figures 1 and 2. A y/y rate needs both the current quarter and the year-ago quarter, which typically holds for only the latest 4 of the 8 quarters fetched. Quarters lacking that pair are left out, so the chart should have 4 bars, not 8.